Mixing tool kinds in one Claude Managed Agents agent leaves a gap in the short Python loop that streams session events. That simple streaming loop checks `evaluated_permission` on custom tool calls and asks the user when the value is `ask`. It contains no matching step for a call to a built-in tool or an MCP tool that pauses for approval. The missing piece is a second `ask` branch, which the developer adds to the loop for built-in and MCP tools.